**Q: We already run on Bedrock and the direct Claude API. Would adding Claude Platform on AWS help as a backup, or does it draw on the same capacity?**

It draws on different capacity. Claude Platform on AWS has its own capacity pool, separate from the first-party Claude API's and from Amazon Bedrock's. You can run workloads on more than one of these platforms and fail over between them.

When you build the failover path, account for the per-platform differences. Claude Platform on AWS uses the base URL `aws-external-anthropic.{region}.api.aws` and the beta SDK client `AnthropicAWS`, while Bedrock has its own URLs and clients. Anthropic manages rate limits and quotas on Claude Platform on AWS, and AWS manages them on Bedrock.